**Q: Any way to mark favorite artifacts in Claude Desktop Code so I can find them again?**

Pin them. Claude Desktop v1.21459.0 (2026-07-14) added artifact pinning in Code, and it put the action in two places: the gallery, and the artifact viewer where you look at a single artifact. That release also added a gallery filter that narrows the view to your pinned artifacts. For example, if you keep returning to two artifacts among dozens, pin each one from the viewer or the gallery, then filter the gallery to pinned items so that only those two appear.